# Code review: a Claude Code GitHub Actions workflow for Google Cloud's Agent Platform

A pull request adds a workflow that runs Claude Code GitHub Actions through Google Cloud's Agent Platform. The author reports an authentication error. The repository has two secrets, `GCP_WORKLOAD_IDENTITY_PROVIDER` and `GCP_SERVICE_ACCOUNT`. These excerpts contain the mistakes:

```yaml
permissions:
  contents: write
  pull-requests: write
  issues: write
```

```yaml
- name: Authenticate to Google Cloud
  id: auth
  uses: google-github-actions/auth@v2
  with:
    workload_identity_provider: ${{ secrets.GCP_WORKLOAD_IDENTITY_PROVIDER }}
    service_account: ${{ secrets.SERVICE_ACCOUNT }}

- uses: anthropics/claude-code-action@v1
  with:
    github_token: ${{ secrets.GITHUB_TOKEN }}
    use_vertex: "true"
    claude_args: '--model claude-sonnet-5'
  env:
    ANTHROPIC_VERTEX_PROJECT_ID: ${{ steps.auth.outputs.project_id }}
    CLOUD_ML_REGION: us-east5
```

**Blocking: missing permission.** The `permissions` block lacks `id-token: write`. This workflow signs in with an OpenID Connect (OIDC) token that Google Cloud trades for credentials, and GitHub issues that token only when the permission is present. Add this line to the block:

```yaml
  id-token: write
```

**Blocking: secret name mismatch.** The `auth` step reads `secrets.SERVICE_ACCOUNT`, but the secret was saved as `GCP_SERVICE_ACCOUNT`. After an authentication failure, always compare the names in the workflow with the names stored on the repository. The corrected line is:

```yaml
    service_account: ${{ secrets.GCP_SERVICE_ACCOUNT }}
```

**Requested: keep credentials out of commits.** The `auth` step writes a credentials file into the checkout. Add `gha-creds-*.json` to `.gitignore` on each branch that Claude commits to.

**Suggestion: cap the run.** The `claude_args` input currently sets only the model. Putting `--max-turns` in that input places a bound on run length and cost. The flag is available whichever provider the action uses, so it still applies if the team later moves to Amazon Bedrock or Microsoft Foundry.